**Q: Our repo pins a model for Claude Code, but I like picking a different one for myself. Will my choice get thrown away every time I restart?**

Not since Claude Code 2.1.117. That release improved `/model`, the slash command for choosing a model, so that your selection persists across restarts even when the project pins a different model. The same release also made it easier to see where the active model came from: the startup header shows when the model in use comes from a project pin or from a managed-settings pin. If you open a session and wonder why a particular model is active, the header is the place to look for that indication.